A support analyst has three tickets from app developers whose requests to a FHIR test server were refused, each with a different message. To route them, he needs to know what each refusal means. The smart-auth.md file in the fhir-developer skill of Anthropic's Claude for Healthcare plugin lists the common SMART on FHIR authorization errors.

Status `401` with `invalid_token` means that the token is expired, malformed or revoked. Status `403` with `insufficient_scope` means that the token is valid but lacks a required scope, the permission string that names allowed resources and actions. Status `403` with `access_denied` means that the resource is outside the patient compartment. Because two of the three errors share status `403`, he reads the error name as well as the number.